**Q: Does the Claude Code install script always give me the newest build? I'd rather be a bit behind the bleeding edge.**

Only if you run it with no argument. Claude Code's native installer takes one optional argument, which can be a release channel (`latest` or `stable`) or a specific version number such as `2.1.89`. Leave it off and you get the latest version.

To stay a bit behind, pass `stable`, which serves a version that is typically about one week old and skips releases with major regressions. On macOS, Linux, or WSL:

```bash
curl -fsSL https://claude.ai/install.sh | bash -s stable
```

Your choice lasts beyond the first install: the channel you pick at install time becomes the default channel that auto-updates follow.